**List and Create Service Account Workspace Members**

List Service Account Workspace Members and Create Service Account Workspace Member are Claude API endpoints that manage service accounts as members of a workspace, from the workspace side. Their shared path starts from the workspace's ID and ends in `/service_accounts`. `GET` lists the service account members, and `POST` creates one. Both require an OAuth access token with the `org:admin` scope, and Admin API keys are not accepted.

```
GET  /v1/organizations/workspaces/{workspace_id}/service_accounts
POST /v1/organizations/workspaces/{workspace_id}/service_accounts
```